An incident coordinator is tidying the channel. One ticket has been silent since yesterday and the main dashboard looks fine, so he considers marking it as no longer active.

Anthropic's On-Call Kit warns about this in its fictional web-shop example. There, INC-368 was flagged stale on the evidence "checkouts flowing again, thread quiet a full day". Hours later it re-fired, because the processor's webhook delivery degraded while checkouts stayed healthy.

The lesson went into `lessons.md` and the staleness rules of `ONCALL.md`: a healthy proxy proves only the path it measures. If the incident's specific symptom isn't something the checks would surface, hold off on flagging it stale and say why. The coordinator should therefore ask whether his dashboard would show this incident's symptom. If it wouldn't, he leaves the ticket unflagged and notes the reason.